**Q: I'm writing a cleanup job against the Claude API. My plan is to delete any Plugin that our pipeline didn't create, since those must be strays. That's safe, right?**

No. Anthropic's documentation warns against deleting a Plugin only because your pipeline did not create it, since a member or an administrator might have added it in claude.ai. The Delete Plugin endpoint is also irreversible:

```
DELETE /v1/organizations/plugins/{plugin_id}
```

This call permanently deletes the Plugin and every version it holds, exactly as when an administrator deletes it in claude.ai. It is not limited to organization-owned Plugins either. The Plugin may belong to the organization or to a member, including a member who has since left the organization.